**New to this. Can someone give me a command I can paste into a terminal to list my Message Batches on the Claude API?**

With your API key in the `ANTHROPIC_API_KEY` environment variable, run:

```bash
curl https://api.anthropic.com/v1/messages/batches \
    -H 'anthropic-version: 2026-10-21' \
    -H "Authorization: Bearer $ANTHROPIC_API_KEY"
```

This calls List Message Batches (`GET /v1/messages/batches`), an endpoint in the beta part of the Claude API reference. The first header sets the API version to `2026-10-21`, and the second sends your key as a bearer token in `Authorization`. A successful call returns status 200 with a JSON object whose `data` array holds the batches in the Workspace, most recently created first. Because the command has no query parameters, the default page size of 20 applies.